# Troubleshooting dynamic workflows launched from the Agent SDK

These entries concern Claude Code dynamic workflows, which are JavaScript orchestration scripts that Claude writes and the `Workflow` tool runs in the background, started here from the Python Agent SDK.

**No workflow starts.** Check three things. The `Workflow` tool has to appear in `allowed_tools`, the prompt has to ask for a workflow, and your code should stream the run through `query()`, which delivers the launch, progress events, and completion.

```python
allowed_tools=["Read", "Write", "Edit", "Glob", "Grep", "Workflow"],
```

**Per-item findings are missing from the session.** This follows from the design. Only the value in the script's `return {...}` statement travels back to the launching session. Intermediate material, such as verdicts and quoted lines, is held in script variables so that Claude's context stays clean. To see more detail, ask in the prompt for it to be part of the workflow result.

**Items appear in different stages at the same moment.** A script that uses `pipeline(items, stage1, stage2, ...)` behaves this way normally. Each item advances independently, so one can be working through stage 2 before another has left stage 1.

**Agents are grouped in an unexpected way in the progress UI.** Open the script and compare two places. The `export const meta = {name, description, phases}` declaration names the workflow and lists the phases that the UI groups agents under. Each `phase("...")` call decides which phase the agents after it belong to.

**Some planned agents have not started.** At most 16 run concurrently, or fewer on machines with limited CPU cores, and the remainder wait in a queue for a free slot.